**Does the MCP tunnel verification loop keep going after one artifact fails?**

It stops at the first failure. This is the script for a Claude Enterprise tunnel release, run with cosign 3 or later and digests from the MCP tunnel releases page:

```bash
(
  set -- \
    --certificate-identity-regexp '^https://github\.com/anthropics/(mcp-gateway|tunnel)/\.github/workflows/publish\.yml@refs/heads/main$' \
    --certificate-oidc-issuer https://token.actions.githubusercontent.com
  for REF in \
    us-docker.pkg.dev/anthropic-public-registry/charts/tunnel@<chart-digest> \
    us-docker.pkg.dev/anthropic-public-registry/images/tunnel-gateway@<gateway-digest> \
    us-docker.pkg.dev/anthropic-public-registry/images/tunnel-client@<client-digest>
  do
    cosign verify "$@" "$REF" > /dev/null &&
      cosign verify-attestation --type slsaprovenance1 "$@" "$REF" > /dev/null &&
      echo "Verified $REF" || exit 1
  done
)
```

Each artifact gets a signature check followed by a provenance check, and `Verified $REF` prints only when both pass. Any failure triggers `|| exit 1`, which leaves the remaining artifacts unchecked. Count the `Verified` lines: with fewer than three, don't deploy the release.